**The permission policy lives on the agent, so my SDK version shouldn't matter for Claude Managed Agents, right? Our environment worker is on an older release.**

It matters. When the SDKs' session tool runner or environment worker serves a tool, an older SDK can run every call, even a denied one. Setting `auto` or `always_ask` on that tool would then not stop execution.

Move to the latest SDK first, and set the `permission_policy` afterwards. The latest release holds a call whose `evaluated_permission` is `ask` until your code sends its `user.tool_confirmation`, so your code has to allow or deny each of those calls. The types for the new fields need that release as well.